Graham, an independent consultant, finishes most client calls with loose ends: something to jot down, a task to remember, a message to write later. He uses Cloze and has seen that its Claude connection has many tools named for people and projects. He wants to know what else is on offer.

The Cloze MCP listing in the Claude Marketplace shows that, besides seven person tools and seven project tools, the Cloze MCP Server offers six others:

```
about_me
add_note
add_todo
full_content
save_draft
timeline
```

None of them carries the `person_` or `project_` prefix, which is how Graham can pick them out of the 20 tools. The listing says that the server lets users securely access their Cloze data and take action, and he can connect it with the listing's "Add to Claude" link.